# Test plan for an application that handles browser use calls itself

These cases suit an application that declares `browser_toolset_20260801` in Messages API requests and processes Claude's tool calls with its own code. (The Python and TypeScript SDKs also offer a browser toolset class, in beta.) Each case feeds a prepared assistant turn to the executor, the component that drives the browser and builds tool results.

**Case 1: one call, then several.** Supply a turn with a single `tool_use` block, then one with `left_click`, `type` and `key`, which forms a batch action. Pass condition: the executor visits every `tool_use` block in `response.content` both times.

**Case 2: complete bookkeeping.** Inspect the outgoing `user` message. Pass condition: the number of browser `tool_result` blocks equals the number of browser calls, each `tool_use_id` matches a call's `id`, and each result repeats the `toolset_name` of its call. The API refuses a follow-up request that leaves a call unanswered.

**Case 3: failure in the middle.** Make the `type` step fail. Pass condition: the click result is normal, the `type` result has `is_error: true` with a description, and `key` never runs. Its result has `is_error: true` and reads `Not executed: an earlier action in this turn failed.` Skipping is required because Claude planned the key press expecting the typing to have succeeded.

**Case 4: unsupported member.** Name a member tool that the executor lacks, then one that you disabled. Pass condition: both blocks receive error results and neither vanishes from the reply.

**Case 5: streaming.** Replay a streamed turn. Each member's `input` shows up whole in a single `input_json_delta` instead of in pieces. Pass condition: no browser action starts until the turn has finished.